A percentage of core code means nothing unless "core" is defined, so the count of lines that gate patches would make unreachable is given as an absolute number and as a share of a stated core. Two more measurements accompany it: how many of the total entry points would be closed, and how each candidate moves along the reachability axes, for example 0-click to 1-click. The results are stored with the pin supplied in the starting instructions. Default Attack Surface Reduction, stage 1 of the attack-surface-analysis skill in Anthropic's Claude Security plugin, demands all of this before it is done.